**Limiting where a new Claude Tag connector applies**

Wanting BigQuery available to Claude in fewer places than the whole organization's workspaces and channels is a matter to sort out before clicking **Connect**. The reason is timing: the moment of saving switches the connector on in all workspaces and all channels. This happens in Claude Tag with the first credential that an admin adds for a service, BigQuery included, from the **Claude's connectors** tab.